**Q: My test server expects PATCH or PUT when the Rust SDK updates a Managed Agents vault. Which of the two does it send?**

It sends neither. In the Anthropic Rust SDK, the beta `update` methods for these Managed Agents objects all send an HTTP `POST` to the object's own path:

- Session resources use `POST /v1/sessions/{session_id}/resources/{resource_id}`.
- Deployments use `POST /v1/deployments/{deployment_id}`.
- Vaults use `POST /v1/vaults/{vault_id}`.
- Vault credentials use `POST /v1/vaults/{vault_id}/credentials/{credential_id}`.
- Memory stores use `POST /v1/memory_stores/{memory_store_id}`.

For the vault case, make your server accept `POST /v1/vaults/{vault_id}` when your code calls `client.beta().vaults().update(VaultUpdateParams)`.